**Quick check: if nobody has written the investigation memo yet, the employment-legal `investigation-summary` skill just has Claude write the summary without one, correct?**

Not correct. The `investigation-summary` skill in the Employment Counsel plugin (`employment-legal`), from Anthropic's claude-for-legal GitHub repository, drafts its HR, leadership or outside counsel summary from the privileged investigation memo. When a matter has no memo, the skill's second instruction applies: "If no memo exists yet, offer to draft the memo first." The step is worded as an offer, so Claude is told to propose drafting the memo ahead of the audience summary.